Totaling from a partial roster silently shorts anyone left on an unread page. Using the first pay rate returned can go wrong too, since an employee may have many rates and most show zero hours; the right one has hours against it. Trusting the active flag alone misses people who are on paid leave or not-on-payroll, because employment status is a different field that must also be read. These three cautions about QuickBooks Payroll data are given to Claude by the payroll-prep skill in Anthropic's Small Business plugin.